**Read-only memory store on a self-hosted Managed Agents worker: what does `access: "read_only"` actually change?**

It changes how the store's directory is registered with the file tools. `EnvironmentWorker`, the SDK worker that executes tools on your infrastructure (Python, TypeScript or Go), adds each downloaded store directory to the file tools' `allowed_roots`. A store attached with `access: "read_only"` also goes into `read_only_roots`. You set the access level when you create the session:

```python
resources=[{"type": "memory_store", "memory_store_id": ..., "access": "read_only"}]
```

The agent then handles memories as files, using the ordinary `read`, `write`, `edit`, `glob` and `grep` tools. The worker registers these roots itself. The `ant` CLI worker and the C#, Java, PHP, Ruby and Rust SDKs don't mount memory stores.